**Quantitative success metrics for Claude skills**

Anthropic's "The Complete Guide to Building Skills for Claude" lists three quantitative metrics and calls them aspirational targets, "rough benchmarks rather than precise thresholds." First, the skill triggers on 90% of relevant queries, measured by running 10-20 test queries and tracking automatic loads versus explicit invocation. Second, it completes the workflow in X tool calls, measured by counting tool calls and total tokens on the same task with and without the skill. Third, it has 0 failed API calls per workflow, checked through MCP server logs, retry rates and error codes.